**Q: I'm new to this plugin. When the weekly growth briefing finishes, where does it show up, and can I get it to my team?**

The marketing-monday skill in Anthropic's Small Business plugin puts the briefing directly in the chat as one page, with the three recommended actions placed last. For keeping or sharing it, the skill tells Claude to offer to save the brief as a file or post it to Slack. That offer is made once, and then Claude is to stop asking. Separately, the skill also delivers the brief in whatever format your stored output preference names, with a visual HTML page as the default.